Status for Claude's computer use tool (screenshot, mouse and keyboard control of a desktop) takes one of two values, available or beta, and it applies to select models only. Each platform keeps its own list of supported models, so the answer depends on the pairing of model and platform. On the Claude API, for example, Claude Opus 5.6 is available and Claude Opus 4.6 is in beta. Microsoft Foundry (hosted on Azure) lists neither of those two models for the tool.